**Q: Some icons on the page are tiny in a full screenshot. Does Claude's browser toolset in the beta Messages API have anything like a magnifying glass?**

It does, and it's called `zoom`. The tool returns a cropped screenshot of a viewport region, scaled up for closer inspection, which helps with small icons, buttons or text. You describe the area with `region`, an array of exactly four numbers in the order [x0, y0, x1, y1]. Those numbers are viewport pixels, the same coordinate space a full screenshot uses, so positions read off a full screenshot apply directly. An optional `tab_id` is the only other field. For example:

```json
{ "region": [100, 50, 300, 150] }
```